**Our orchestrator can only create Jobs in the runners' namespace, so I consider it low risk, even with the Agent Proxy in the same cluster. Am I missing something?**

You are. Being able to create Jobs means being able to start any pod in that namespace. For Claude Code self-hosted runners behind the Agent Proxy (public beta), first give the runner's pod template the non-root settings, then enforce the `restricted` Pod Security Standard from a shell with cluster access:

```bash
kubectl label --overwrite namespace claude-runners pod-security.kubernetes.io/enforce=restricted
```

Since your proxy shares the cluster, you also need an admission policy that rejects pods in the runners' namespace targeting the proxy's nodes. Without one, move the proxy to a VM or a separate cluster.